A manufacturer is budgeting for an internal maintenance-manual assistant. The developer found no Anthropic fee for the safeguards feature, so she entered zero in that row of the spreadsheet.

She is half right. Anthropic charges nothing for Enterprise Frontier Safeguards (EFS), which is in beta. But EFS on Claude Models on Google Cloud (Anthropic managed) uses the company's own Google Cloud Storage bucket, and the cloud provider bills for:

- storage
- reads and writes
- key operations
- any applicable network transfer

Network transfer deserves its own line. Anthropic reads from and writes to the bucket from its own regions, and that can affect transfer costs. She should choose the cloud account and a supported region for the bucket before setup begins, and put these charges under the cloud bill in her estimate.